**Making a codebase readable and checkable for agents**

Tests and lint rules are deterministic checks, and an agent relies on checks like these to show whether its work is correct. They are one of two requirements for making a codebase easy for agents to read and check, the other being context about the code itself. This pairing of context and deterministic checks comes from Anthropic's article "The path to an AI-native SDLC," published December 17, 2026, where SDLC means software development lifecycle.